# The cloud browser in Claude: what it is and what Claude can see

The cloud browser in Claude is a browser that runs on Anthropic's servers. A person can take control of it for a particular step, such as signing in to a website, and then hand it back to Claude. The feature is in beta and is rolling out gradually to Pro, Max, and Ultra plans, on web, desktop, and mobile. Free, Team, and Enterprise plans don't have it.

## Control and visibility are separate

Taking control changes who operates the browser. While the person is in control, Claude can't use it. Claude can still see whatever the person enters, though, and it can see any pages that remain open when the browser is handed back.

## Hiding of sensitive entries

Anthropic tries to hide four kinds of entries from Claude:

- passwords
- card numbers
- card security codes
- one-time codes

Whether the hiding works depends on how the website is built, so users shouldn't rely on it. One-time codes show the limitation clearly: a code can be hidden only when the website marks the input field as a one-time code field. If a site collects the code in a field without that marking, the code can't be hidden from Claude.

**Review question.** A Max subscriber takes control of the cloud browser and types a search term into a shop's search box. Can Claude click around the page at the same moment? Can it see the term?

**Answer.** Claude can't use the browser until control returns to it, but it can see the term that was entered.